**User profile causes of a lasting 404 on Claude Platform**

User profiles are behind two possible causes of a lasting 404 on a Safety Cases API message read, which is a request to read a flagged message, on Claude Platform. One is an `anthropic-user-profile-id` header that doesn't match the message. The other arises when you sent the message with a user profile and your credential can't read messages of that kind.